**Design note: supervising a TypeScript Agent SDK session behind a gateway**

*Context.* Our host service runs Claude Code sessions through the TypeScript Agent SDK, and API traffic passes through a gateway set in `ANTHROPIC_BASE_URL`. The host must decide when a session is alive and how to stop work.

*One handle per session.* `query()` returns a `Query` object, declared as `interface Query extends AsyncGenerator<SDKMessage, void>`. The same object yields `SDKMessage` values and carries the methods that control and inspect the session, so the host stores it instead of only looping over it.

*Liveness.* The gateway can keep a response open using keep-alive pings. Claude Code's stream watchdog, which aborts responses whose body stops streaming, waits such a response out, and during that time a host with `includePartialMessages` set still gets `ping` stream events. We set that option and reset our own silence timer on each ping. We require Claude Code v2.1.257 or later, because earlier versions stopped the frames 5 minutes after the last real stream event.

*Stalled subagents.* We leave these to Claude Code. The watchdog behind `CLAUDE_ASYNC_AGENT_STALL_TIMEOUT_MS` resets on each stream event, and on a stall it aborts the subagent and tells the parent. A background subagent's task is additionally marked failed, with any partial result attached.

*Control surface.* The host uses these `Query` methods:

- `interrupt()`, available only in streaming input mode
- `stopTask(taskId)`
- `backgroundTasks(toolUseId?)`, which resolves to a boolean
- `streamInput(stream)`, taking an `AsyncIterable<SDKUserMessage>`
- `rewindFiles(userMessageId, options?)`, which requires `enableFileCheckpointing: true` and previews changes when given `{ dryRun: true }`
- `close()`, which returns `void` and not a Promise, so shutdown code has nothing to await